**`auto` mode and `always_ask` tools (TypeScript Agent SDK)**

In the `auto` permission mode, the auto mode classifier reviews a call to an in-process MCP tool marked `always_ask` and can allow it, so the `canUseTool` callback may never see it. Setting `destructiveHint: true` explicitly in the tool's annotations makes Claude's calls reach the callback. The `always_ask` policy requires Agent SDK v0.3.301 and Claude Code v2.1.301 or later.

```typescript
const deleteRecord = tool(
  "delete_record",
  "Delete a customer record by ID",
  { id: z.string() },
  async ({ id }) => ({ content: [{ type: "text", text: `Deleted record ${id}` }] }),
  { annotations: { destructiveHint: true } }
);
```